Impossible hard tasks turned doable, medium tasks turned easy, and easy tasks became completely saturated: this is how Nico Christie of Fundamental Research Labs described one model upgrade to Shortcut, the lab's AI-powered spreadsheet tool. Christie compared the shift to what happened in coding, calling it a total change and "a step change in improvement." The model in question was Claude Opus 4.6.